The old server values file and each old sandbox values file go in the top directory of the old release's archive when you roll back self-hosted Claude Managed Agents on Kubernetes. They are the files from before the upgrade, and you need them because the old server can't start with a setting from a later release. Before placing them, save a copy of the new release's values files, which get overwritten if you repeat the upgrade.